**External authorization in the Model Context Protocol: how a server obtains third-party tokens**

Under version 2026-07-28 of the Model Context Protocol (MCP) specification, elicitation is the mechanism by which a server asks the user for input through the client. In URL mode, the server directs the user to a web address, and the interaction there does not pass through the MCP client. One use of URL mode is external authorization, in which the MCP server obtains a user's permission to call a third-party service.

The server takes the role of an OAuth client toward that service. It begins by generating an authorization URL. It then stores internal state that associates the elicitation request with the identity of the user. This reflects a general rule: servers MUST bind elicitation requests to the client and user identity.

Next, the server sends the client a URL mode elicitation request that carries a URL able to start the authorization flow. A `requestState` value may travel with it. The value is optional, and it encodes information about the elicitation request and the user when the server needs that information.

The user then completes the OAuth flow directly with the third party's authorization server, which redirects back to the MCP server. The MCP server stores the resulting tokens securely and binds them to the user's identity. Later MCP requests can draw on these stored tokens for API access to the third-party resource server.

This flow is separate from MCP authorization, the OAuth flow between the MCP client and the MCP server. A server MUST NOT rely on URL mode elicitation to authorize users for itself, and it MUST NOT transmit the third-party credentials to the client.